**My prototype calls the Messages API and shows those little "what Claude is working on" lines, and people love them. If I port it to Managed Agents, do they come along?**

They don't. Those lines are thinking titles, a beta feature that only the Messages API supports. You turn them on there through the `display` setting inside the `thinking` field, on a streamed request that sends the `thinking-display-titles-2026-12-01` header. A Managed Agents agent has no `thinking` field at all, so there is no display setting for you to switch to `"titles"`.

That leaves two routes. Keep the feature on the Messages API if the titles themselves matter to your interface, or move to Managed Agents and follow the agent's progress with session events.